A platform engineer has just added the Honeycomb plugin from the Claude plugin marketplace and works in Claude Code all day. She now wants Claude Code connected to her company's Honeycomb data and is looking for the step that establishes the link.

The plugin lists one command for this job:

```
/honeycomb-setup
```

Its description reads "Set up the Honeycomb MCP server connection for Claude Code". She runs it in Claude Code to set up that connection.

The command matters because the Honeycomb plugin is designed to complement the Honeycomb MCP server. The plugin supplies skills, agents and workflows for query patterns, production investigations, SLOs, OpenTelemetry instrumentation and Beeline migration, while `/honeycomb-setup` takes care of connecting Claude Code to the server those pieces are meant to accompany.